The + button sits next to the prompt box in the Code tab of Claude Desktop, the tab that holds Claude Code. Clicking it gives access to four things: file attachments, skills, connectors, and plugins. It is the control to use when you want any of these while writing a prompt for a session.